Attaching, fetching, changing, listing and removing are the five things Python or TypeScript code can do with the resources on a Claude Managed Agents (beta) session. The matching methods under `client.beta.sessions.resources` are `add`, `retrieve`, `update`, `list` and `delete`, in that order. The first name is the easy one to get wrong. Sessions themselves are made with `client.beta.sessions.create`, but a `file` or `github_repository` is attached with `client.beta.sessions.resources.add` and not with a method called `create`.